**Q: Is it true that Opus 5.5 is 78% cheaper than Opus 5 across the board?**

No, the 78% figure is narrower than that. According to Anthropic's guide "Building always-on agents," published November 13, 2026, Opus 5.5 cost 78% less per solved task than Opus 5 on one long-horizon coding benchmark. For typical workloads, the same guide put the figure at 40% less. The guide used the gap between those two numbers to support its point that intelligence was becoming cheaper and that long-horizon tasks benefited most, which it named as one reason always-on agents had become more practical to run.